A team running a homework-help service passed its evaluation review with no serious findings. The lead asks what to do with the tests from here on.

The eval-audit-and-sweep skill's `audit.md`, from the "Picking the Right Model" workshop in Anthropic's cwc-workshops repository, has Claude suggest two practices whatever an audit finds. One is treating the eval as a living suite, maintained like a test suite: failure modes found in production become new cases, saturated items are retired or hardened, and the grader is re-calibrated when it drifts. The other is having a strong model read the tasks, the rubric and a handful of graded transcripts, and asking where a reasonable person might disagree with the label. This cheaply surfaces ambiguity the authors no longer notice. The scaled-up version, one isolated judgement per task, yields a shortlist for human review rather than a substitute for it.